The Claude widget, which gives Claude for iOS buttons for a new chat, dictation mode and a photo, is added to the Home Screen on iOS 18 and above in six steps:

1. Touch and hold a widget or an empty area of the Home Screen until the apps jiggle.
2. Tap Edit in the upper-left corner.
3. Tap Add Widget.
4. Search for and select Claude.
5. Tap Add Widget.
6. Tap Done.

Interactions started through it count toward the usage limit.